Four checkboxes' worth of permissions stand between a cinema chain's developer and a new Claude Enterprise integration, and ticking everything looks like the quickest route.

Those permissions are the scopes of a Compliance Access Key, the credential for Claude's Compliance API. A key takes one or more of them when it is created:

| Scope | Grants |
| --- | --- |
| `read:compliance_activities` | Reading the Activity Feed |
| `read:compliance_user_data` | Reading chats, files, projects, session transcripts, users and group members |
| `delete:compliance_user_data` | Deleting chats, files, projects and code artifacts |
| `read:compliance_org_data` | Reading organization metadata and effective settings |

The right choice is the smallest set that the integration needs. If it only shows organization names and settings, `read:compliance_org_data` is enough. Scopes cannot be edited afterward, so a different set requires creating a new key and then deleting the old one.